A solo founder built the first version of her event-planning app quickly, with AI writing the code. Sign-ups jumped in the first weeks. Now she has two worries: that the code will become hard to change, and that the early excitement may not reflect lasting demand.

Anthropic's "The founder's playbook: Building an AI-native startup," published on May 14, 2026, takes up both. For the first worry, it shares architecture, scope, and security practices that keep AI-generated MVP (minimum viable product) codebases from accruing technical debt, the future rework that builds up from early shortcuts. For the second, it provides a measurement framework for distinguishing genuine product-market fit from early hype. She can apply the practices to how her app is structured, scoped, and secured, and use the framework to judge what her sign-up numbers mean.